An event-ticketing back office gives Claude tools in bundles: one group comes from an MCP server for the seating system, and another lets Claude operate a web browser. The developer wants these definitions cached but can't find an individual tool to mark as the end of the cached portion.

In the Claude API, a toolset is marked as a unit. The prompt caching marker `cache_control: {"type": "ephemeral"}` belongs on the toolset entry itself, never on one of its members.

For an `mcp_toolset` entry, the developer has no control over the order of the tools inside, so the API applies the breakpoint to whichever tool comes last once the set is expanded. The computer use and browser use toolsets follow the same placement rule, and their breakpoint lands right after the toolset's definition.